Kristy Crabtree of the International Rescue Committee (IRC) told Anthropic how she thinks the humanitarian sector should talk about AI. Instead of "AI did this thing," the framing should be "health outcomes changed in this way, and AI was a part of that." Referring to the IRC's pilot of dashboards built with Claude, she said the visualizations made for better health outcomes in Burkina Faso, and that this is the story to share. The IRC knew its prevention and response work on sexually transmitted infections (STIs) had worked, she said, because it had better visualizations.